**`pnpm test:ecosystem` in anthropic-sdk-typescript**

`pnpm test:ecosystem` runs `ecosystem-tests/cli.mts` in anthropics/anthropic-sdk-typescript, the repository of the official TypeScript SDK for the Claude API. It tests against real runtimes and bundlers, including Deno, Bun, Cloudflare Workers, edge, browsers and TypeScript 5.0. The repository's CLAUDE.md sets a condition on the `knownFailure` marker: a project may be marked with it only when its fix is already tracked.

```sh
pnpm test:ecosystem
```